**No background re-encryption to wait for**

The release checklist for a board-game rules assistant includes the step "wait until old uploads have moved to our key." The team has just connected its own encryption key on Claude Platform, and a developer keeps looking for a progress indicator.

That step never completes, because no such migration takes place. With customer-managed encryption keys (CMEK), the team's key wraps the data keys that encrypt stored data, and it protects only data written after the key takes effect. Existing data, meaning prior chats, files, and sessions, stays under Anthropic's key and isn't re-encrypted.

The checklist should record two groups instead. Rulebook files uploaded before the key took effect remain under Anthropic's key. Data written afterward falls under the team's key, within the kinds of data that CMEK protects for that product.